Nothing gets appended to the name when Claude API code targets Claude Opus 5.6. A deployment script that expects to add a date to the end of the model name, or to look up an alias that differs from the real ID, has nothing to add and nothing to look up for this model. Claude Opus 5.6 has a single fixed ID without a date or an alias, and that ID is `claude-opus-5-6`.